# How to run a first cost query with the Usage & Cost Admin API (Python)

The Usage & Cost Admin API gives programmatic access to an organization's Claude API usage and spending. Its Cost API returns financial data, and the steps below fetch it with Python's `requests` library.

**1. Get the right key.** The call needs an Admin API key from Claude Console, which begins with `sk-ant-admin`. Keep it in an environment variable and out of version control.

**2. Pick a short window.** Test a new integration on a small date range before widening it. Two days is enough to see the response shape. Both `starting_at` and `ending_at` use the format `%Y-%m-%dT%H:%M:%SZ`.

**3. Send a GET request to `cost_report`.** Passing `workspace_id` and `description` in `group_by[]` splits the costs by workspace and by cost description.

```python
import os
from datetime import datetime, time, timedelta
import requests

end_time = datetime.combine(datetime.utcnow(), time.min)
start_time = end_time - timedelta(days=2)

response = requests.get(
    "https://api.anthropic.com/v1/organizations/cost_report",
    headers={
        "anthropic-version": "2023-06-01",
        "x-api-key": os.getenv("ANTHROPIC_ADMIN_API_KEY"),
        "Content-Type": "application/json",
    },
    params={
        "starting_at": start_time.strftime("%Y-%m-%dT%H:%M:%SZ"),
        "ending_at": end_time.strftime("%Y-%m-%dT%H:%M:%SZ"),
        "group_by[]": ["workspace_id", "description"],
    },
    timeout=30,
)
response.raise_for_status()
report = response.json()
```

**4. Walk the response.** The `data` array holds time buckets, each covering one slice of the requested period. A bucket carries a `starting_at` timestamp, whose first 10 characters are the date, and a `results` list. Each result includes `amount`, `currency`, `workspace_id` and `description`.

```python
for bucket in report.get("data", []):
    date = bucket["starting_at"][:10]
    for result in bucket["results"]:
        print(date, result.get("workspace_id"), result.get("description"))
```

**5. Plan before scaling up.** Once the short query looks right, consider how long your use case needs to retain this data, then extend the date range.